**The Claude Agent SDK always uses whichever profile I activated in `ant`, correct? That's what I told my team.**

Correct in the usual case, with one exception to pass along. Claude Code and the Claude Agent SDK honor the same profile resolution as Anthropic's `ant` CLI, so a profile (a saved login) from `ant auth login` normally serves them too.

The exception needs two conditions together: the `CLAUDE_CONFIG_DIR` environment variable is set, and the directory it names has a profile of its own. You can recognize such a profile by its name, which is `claude-code-` followed by eight characters. When both hold, Claude Code and the Agent SDK don't follow `ant`'s resolution. If the variable is unset, or the directory has no such profile, they do.